`streamIdleTimeout` is an Anthropic TypeScript SDK option that sets how long a started stream may go without receiving data before it fails. The default limit is 5 minutes. The option accepts a number of milliseconds, or `null` to remove the limit, and it can be placed on the client or on an individual request.

```typescript
const client = new Anthropic({
  streamIdleTimeout: 60 * 1000
});
```